A solo developer, Tomasz, has drafted one optional add-on for the Model Context Protocol (MCP). He assumed each such add-on would stand on its own, and he is puzzled that official ones live in shared homes with their own maintainers.

Those shared homes are extension repositories. SEP-2133, the Final proposal created 2025-01-21 that set up MCP extensions (optional capabilities beyond the core protocol), chose repositories over individual, independent extensions. A repository gives related extensions a natural grouping and a governance structure, and its maintainers can enforce structure and conformity on the extensions inside it.

If Tomasz's idea is to become an official extension, he should expect repository maintainers to hold it to their structure and conformity requirements. SEP-2133 said externally maintained extensions would likely come at a later stage. It is kept as a historical record, and the current specification takes precedence.